Only the 5.2 and 5.1 versions of Mythos and Fable, four models in total (`claude-mythos-5-2`, `claude-fable-5-2`, `claude-mythos-5-1`, `claude-fable-5-1`), can provide guidance when the executor is Claude Fable 5.1 or Claude Mythos 5.1. This limit applies to the advisor tool, in beta on the Claude API, through which a working executor model consults an advisor model mid-generation. Naming any Opus, Sonnet or Haiku model as advisor to these two executors forms an invalid pair and produces a `400 invalid_request_error`.